**Q: What happens in the Invoices & Payments for GoHighLevel plugin when my request has nothing to do with billing?**

One of the plugin's eight skills, `more-gohighlevel-tools`, is meant for that situation. It reads or changes any part of GoHighLevel other than invoices and payments, and it can show everything MakeBox can do there. The skill's description says to use it when no other installed skill fits. A request about unpaid invoices or recurring billing belongs to one of the dedicated skills in this MakeBox plugin for Claude, while a GoHighLevel request that no installed skill matches goes to `more-gohighlevel-tools`.